Searching the properties of `AnthropicClient` for a place to pass in a tracing object turns up nothing, and the developer of a library-catalog assistant suspects she has overlooked a constructor argument. Her C# service already builds an OpenTelemetry tracer provider, the object that collects spans and exports them.

Nothing was overlooked: the Anthropic C# SDK has no tracer-provider option. The link is made from the provider's side. The SDK's spans go to every tracer provider that adds `com.anthropic.sdk.csharp*` with `AddSource`:

```csharp
using var tracerProvider = Sdk.CreateTracerProviderBuilder()
    .AddSource("com.anthropic.sdk.csharp*")
    .AddConsoleExporter()
    .Build();

AnthropicClient client = new();
```

Her existing builder needs only that `AddSource` line, in place before the first call that should be traced. The word "every" matters in a process with more than one provider: if two of them add the source, both receive the SDK's spans.